**Making an MCP tunnel CA independent of `openssl.cnf` defaults**

A CA for a Claude Platform MCP tunnel (research preview) should meet the certificate requirements whatever defaults the host's distribution puts in `openssl.cnf`. The manual Docker Compose install achieves this by spelling out `basicConstraints=critical,CA:TRUE`, `keyUsage=critical,keyCertSign,cRLSign` and `subjectKeyIdentifier=hash` on the command line. Each one is an `-addext` argument to the `openssl req -x509` call that self-signs the 3650-day CA:

```bash
openssl req -x509 -newkey rsa:2048 -nodes \
  -keyout data/ca.key -out data/ca.crt \
  -days 3650 -subj "/CN=mcp-tunnel-ca" \
  -addext "basicConstraints=critical,CA:TRUE" \
  -addext "keyUsage=critical,keyCertSign,cRLSign" \
  -addext "subjectKeyIdentifier=hash"
```